**Why would a secret in a request body be riskier than one in a header? I'm configuring a Claude Managed Agents credential.**

Request bodies are often assembled from content the agent reads, which leaves a key there more exposed. In Managed Agents (beta), `injection_location` on a vault's environment variable credential decides where the real secret replaces its placeholder. The recommended value is:

```json
{"header": true, "body": false}
```

Before applying it, confirm that the service reads the key from a header. A service that expects it in the body gets the placeholder instead and rejects the request. The setting also doesn't restrict usage: sandbox code can still use the key on every host the credential allows.